# Decision Guide: Which Marker or Flag Does a Business Pulse Line Get?

The business-pulse output template in Anthropic's Small Business plugin uses arrows, color flags and short labels to mark figures in a Business Pulse report. The questions below show which one applies.

**Did a figure move by less than 1%?** It is flat, and it gets ▬. Otherwise it gets ▲ for up or ▼ for down. Whichever arrow is used, the template tells Claude always to put the delta value after it with a space in between, so `▲ USD 2k` is right and `▲USD 2k` is wrong.

**How old is the receivable?** Accounts receivable (AR) aging sorts unpaid amounts into three buckets. The 0–30 day bucket has no flag in the template. A nonzero 31–60 day bucket is flagged yellow, and a nonzero 61+ day bucket is flagged red.

**Is a transaction failed, pending or large?** It goes on the unusual transactions list in Revenue & Sales. With none to list, the report says "No unusual transactions this week." The same part shows 7-day settlements against the prior 7 days, plus PayPal and Square totals that are omitted if not connected.

**Has a deal gone cold, slipped or stalled?** It belongs under "Deals needing attention" in Pipeline, and an empty list becomes "No deals flagged this week." Above that list sit four metrics, where `{{CCY}}` is the currency code placeholder and WoW means week over week:

```markdown
- **Weighted pipeline**: {{CCY}} {{WEIGHTED}} ({{▲|▼|▬}} {{CCY}} {{DELTA}} WoW)
- **Coverage vs. target**: {{RATIO}}x monthly target {{🟢|🟡|🔴}}
- **Closed-won this week**: {{CCY}} {{CW}} across {{N}} deals
- **New deals created**: {{N}} ({{CCY}} {{TOTAL}})
```